A university's IT office caps how many tokens each researcher may use in a period. Researchers complain that they hit the cap in the middle of a task and would like earlier notice.

For third-party (3P) deployments, Claude Desktop v4.29.0 (2026-10-27) added a warning for this. The cap itself is set with `inferenceMaxTokensPerWindow` and `inferenceTokenWindowHours`. Once a person has used 75% of that token limit, a warning appears in Cowork, Chat and Code.

If the office wants the notice at another point, it sets `inferenceTokenWarningPercent` to a value from 1 to 100. A value of 50 would alert researchers at the halfway mark. When a person reaches the limit itself, the warning reads "Token limit reached" and cannot be closed.